# Pre-launch checklist for offering Linked billing

Work through these checks before shipping Linked billing, the Claude Platform OAuth feature that lets customers pay for your product's Claude usage through their own Claude organization.

**1. Audience.** Are most of your users Claude Platform customers with a Claude organization of their own? That is the kind of product the feature fits.

**2. Your own billing.** Your organization must pay Anthropic directly, with prepaid credits or invoiced billing, or you can't offer the feature.

**3. Beta risk.** Claude Platform OAuth is a Beta Service, meaning prerelease software. It is provided under your agreement with Anthropic, such as the Commercial Terms of Service, and under the Service Specific Terms. Endpoints, parameters, and behavior can change while the beta runs, and it might not be suitable for production use.

**4. Beta header.** Linked billing is in beta on the Claude API. Add `user-profiles-billing-2026-10-01` to requests that send `billing_policy`, the body field that chooses the payer. Other requests don't need it.

**5. Models.** Confirm that each model you call is supported:

| Family | Model IDs |
| --- | --- |
| Fable | `claude-fable-5-2`, `claude-fable-5-1`, `claude-fable-5` |
| Mythos | `claude-mythos-5-2`, `claude-mythos-5-1`, `claude-mythos-5`, `claude-mythos-preview` |
| Opus | `claude-opus-5-6`, `claude-opus-5-5`, `claude-opus-5`, `claude-opus-4-8`, `claude-opus-4-7`, `claude-opus-4-6`, `claude-opus-4-5-20251101` |
| Sonnet | `claude-sonnet-5-6`, `claude-sonnet-5-5`, `claude-sonnet-5`, `claude-sonnet-4-6` |
| Haiku | `claude-haiku-5-5`, `claude-haiku-4-5-20251001` |

**6. Unbillable traffic.** List the requests that no customer can be charged for: those for a customer whose organization can't be billed this way, and those to an endpoint that can't bill a customer, such as Message Batches or Claude Managed Agents. Serving them means sending them as requests that you pay for, so budget for that cost.